**`subject` in a `federated_actor`**

`subject` holds the caller's identifier in a `federated_actor`. That is the sender type of a Safety Case's flagged message on two platforms: Claude Platform on AWS and Claude Models on Google Cloud (Anthropic managed). The Safety Cases API, in beta on both, returns it under `actor` in a message read. On Google Cloud the same object includes `provider.project_number`, the project's number. On AWS, if `subject` is a role session's ARN, the caller might have chosen the session name.